Out of the box, Claude Desktop opens Quick Entry when a macOS user double-taps Option, or when a user on another platform presses `Ctrl+Alt+Space`. An administrator of a third-party (3P) deployment may prefer a different default, such as Ctrl+Alt+K. The new default applies to people who have not chosen their own shortcut in Settings. The managed-configuration key for this is the string `quickEntryDefaultShortcut`, shown in the app as "Default Quick Entry shortcut" and supported since version 3.1623.0. Leaving it unset preserves the built-in shortcuts.